**Backend engineer here. The iOS team says they'll use `.proxied` in Claude for Foundation Models. What does my service have to do? Is there some Apple-specific format to translate?**

Your service receives standard Messages API requests, so it can forward them in that format. Claude for Foundation Models is the beta Swift package that exposes Claude through Apple's Foundation Models framework, and its `.proxied` auth mode sends traffic to your back end so that the app holds no key.

The proxy has two jobs. First, it attaches a credential as `Authorization: Bearer <credential>`, where the credential is either a Workload Identity Federation access token or a Developer API key. Second, it forwards the request to `https://api.anthropic.com`.